**Q: People keep mentioning "cache hits" with Claude's API. What is that, and how do I get one?**

A cache hit is a Claude API call that reads from an existing prompt cache entry instead of processing all of those tokens again. To get one, first make a call with `"cache_control": {"type": "ephemeral"}` on your content, which creates the entry. Then make another call with the same content and the same `cache_control` parameter. That second call is where the performance benefit of prompt caching appears. The Claude Cookbook tutorial (August 14, 2024, `claude-sonnet-4-5`) measured 3.66 seconds for its cache hit on Pride and Prejudice, against 6.86 seconds for the non-cached baseline. The `cache_read_input_tokens` usage field shows how many tokens came from the cache.